"Cached, not verified" is the label attached to facts about a Claude API latency lever (a change meant to shorten the wait) when they come from a stored copy because the live page could not be fetched. Normally a lever's availability, parameters, limits and price are confirmed on its live documentation page, and any dollar figure on the live pricing page. A failed fetch is reported, and the label tells the reader the details were not checked.